A developer at a tutoring company wants students to join their Zoom lessons inside the company's website. He needs the library to install and a full example to study.

Zoom's Meeting SDK is the product for this, and two official repositories cover his needs. The first, `meetingsdk-web` (https://github.com/zoom/meetingsdk-web), is the NPM package for embedding Zoom meetings. The second, `meetingsdk-web-sample` (https://github.com/zoom/meetingsdk-web-sample), is the Web SDK sample, and it covers both Component View and Client View, so he can compare the two in one place.

Both appear under Meeting SDK in `community-repos.md`, the curated list of Zoom samples inside the Zoom plugin for Claude in Anthropic's `knowledge-work-plugins` repository. The package is what goes into his project, and the sample is what he reads to see it in use.